Suppose an advisor opens her list of past conversations a week after setup and finds one about interval funds that she never typed. Without warning, she might wonder who started it.

The CAIS onboarding rules in Anthropic's Claude for Financial Advisors plugin head this off. During onboarding, once CAIS is connected, Claude asks CAISey, CAIS's assistant, an example question that opens a thread of its own. The rules then tell Claude to say two things: that it asked CAISey, and that the question is now one of the advisor's own threads in their CAISey history. The stated purpose is that a thread the advisor doesn't remember opening is no surprise there. Having been told at setup, she can recognize the entry as the onboarding example.